From habit, the developer of a farm-equipment manual Q&A tool on the Claude API wants to lock away a third of his eval questions for a last check of whichever faster setup wins. Whether that is right depends on how many questions he has.

A measured latency search, which weighs many latency changes on an eval, ends with a final re-run whose numbers are the ones reported. Tasks are set aside for that re-run only if both sets, the one used for searching and the one held out, keep enough tasks for the percentile he chose to measure.

When splitting would leave either set too thin for that percentile, he holds nothing out. The final re-run is then a fresh pass over the same tasks, and the report states that this is what was done.